Direct-quote extraction is recommended for Claude when a task involves a long document, and "long" here means more than 20k tokens. The prompt asks Claude to pull out word-for-word quotes first and only then carry out the real job, such as an analysis or a review. Working from those quotes anchors the response in the actual text, which lowers hallucinations (statements that are factually incorrect or inconsistent with the supplied context). The technique reduces such errors but does not rule them out, so important details should still be checked.